Two partners run a small veterinary clinic. One schedules her days in Microsoft Outlook, while the other has kept everything in Google Calendar for years and won't move. Each would like scheduling help inside Claude, and they want to know whether a single tool can serve both of them without either switching calendar apps.

The Reclaim.ai listing in the Claude marketplace names both services: it says Reclaim.ai supports Microsoft Outlook and Google Calendar. By that listing's account, neither partner has to change calendar products to use it. Reclaim.ai describes itself there as advanced scheduling for personal and work calendars, and each partner can reach it from the listing's "Add to Claude" link.